**Asking Claude for a bare JSON moderation verdict**

Code that passes Claude's reply straight to a JSON parser needs the object alone, so the prompt says "Respond with ONLY a JSON object" and "Do not include markdown formatting or code fences in your response." The requested fields are `violation` (a Boolean), `categories` (a list) and `explanation` (included only on a violation). The inputs sit in separate tags, followed by a reminder:

```
Message:
<message>{message}</message>

Unsafe Categories and Their Definitions:
<categories>
{unsafe_category_str}
</categories>

It's important that you remember all unsafe categories and their definitions.
```

Together these pieces form the prompt inside `moderate_message_with_definitions`, Anthropic's Python moderation example for the Claude API.